A developer runs a language-tutoring app against two models, Claude Opus 5.6 and Claude Sonnet 5.5. When his code alters a lesson's system prompt mid-conversation, Claude Opus 5.6 returns a 400 error, while Claude Sonnet 5.5 might or might not. He wants to pick the outcome himself and get more detail in responses.

The cause is the Claude API's prefix check, which fails a returned thinking block if `system`, `tools`, or an earlier message changed after Claude produced it. The beta header `thinking-binding-controls-2026-08-01` adds two things. The request setting `thinking.block_binding.prefix_mismatch_behavior` chooses the result of a failed check: `"error"` rejects the request, and `"drop_block"` drops the invalid blocks. The response also gains an `input_transformations` array. In the Python SDK, he calls `client.beta.messages.create` with:

```python
betas=["thinking-binding-controls-2026-08-01"],
thinking={
    "type": "adaptive",
    "block_binding": {"prefix_mismatch_behavior": "error"},
},
```